**Design note: operational controls for a multi-tenant product at Specialized Access**

*Context.* Our product is a Constrained Offering under the Anthropic Cyber Defender Program Requirements, which govern constrained products approved through the Cyber Verification Program. It makes a Program Model (a model named in our Offering Approval) available at the Specialized Access tier. The tenants are our Approved End Customers.

*Isolation.* One tenant's data has to stay apart from every other tenant's. We logically isolate Inputs, Outputs, files, artifacts and model context, which includes session, memory, cache, retrieval index, and tool or agent state. Nothing from one tenant may reach an invocation made for another or affect what another receives.

*Vulnerability management.* This tier requires a documented program that covers the offering and is consistent with industry standards.

*Misuse logging and monitoring.* Every Program Model invocation is logged so that it can be attributed to a tenant and an individual user, and logs are retained for at least 90 days. Each request carries a unique tenant identifier. Without per-tenant identifiers, Anthropic may need to suspend access for the whole offering instead of one tenant. When Anthropic sends a misuse or safety signal, review begins within 48 hours, and mitigation and a written disposition follow within 7 days.

*Fallback.* Model access can be suspended, and the product must have a fallback for that case. Traffic fails over to a Claude model that is not a Program Model.

*Reuse at Red Team Access.* The summary table lists the same controls for Red Team Access, apart from a formal review that addresses each tier's own capability. A Red Team Access product could start from this design, subject to its own written requirements from Anthropic.